A newly appointed hospital board member notices that the hospital regularly sends out standardized information about patients who had the same heart procedure, and she asks where it goes and what the hospital gains. The destination is a clinical registry. As Anthropic's April 8, 2026 article on Carta Healthcare explains, clinical registries collect standardized data on patients who share a common diagnosis, procedure or condition. Hospitals submit to them for three purposes: to benchmark outcomes, to identify gaps in care and to drive quality improvement. The article attaches a condition that matters to a board member: a registry is only as valuable as the data that feeds it, and producing that data is harder than it looks. The work of producing it from patient records is called clinical data abstraction, which Carta Healthcare's Lighthouse platform performs using Claude.